After a weather-data key was pasted into a team chat by mistake, the developer of a ski-resort conditions agent issued a new one. Her runbook says to retire the stored entry and rebuild it from scratch.

That is more work than Claude Managed Agents requires. A credential in a vault (the credential store) can be updated in place for its secret values and its `display_name`. She updates the secret and leaves the credential active. Archiving is needed only to change `mcp_server_url`, `secret_name`, `token_endpoint` or `client_id`.

Environment-variable credentials also allow updating `injection_location`, which controls whether the secret is substituted into request headers, bodies or both. On update, its fields merge individually, so this disables body substitution and leaves `header` unchanged:

```json
{ "injection_location": { "body": false } }
```

An update that would disable both locations returns 400. The new secret is stored as provided and is not validated until session runtime.